`--mito_name`, `--keep_mito` and `--min_reps_consensus` appear among the common parameters in the bio-research plugin's nf-core/atacseq 2.1.2 reference (anthropics/knowledge-work-plugins). `--mito_name` names the mitochondrial chromosome and defaults to chrM. `--keep_mito` controls whether mitochondrial reads are kept and defaults to false. `--min_reps_consensus` sets the minimum number of replicates for consensus peaks, the peaks merged across replicates, and its default is 1.